EFS, in full Enterprise Frontier Safeguards, has a different access route on each of two cloud platforms. On Claude Models on Google Cloud (Google managed), your Anthropic account team provides access. On Amazon Bedrock, AWS does. The offering is Anthropic's beta Zero Data Retention for eligible organizations that use Claude's most capable models.